A training coordinator at a retail chain wants to invite the heaviest Claude users to lead lunchtime workshops. A colleague's old notebook ranks people by usage and plots overall activity, but on the newest API version the address column is empty and the plot has nothing to draw.

The notebook pulls from the Claude Enterprise Analytics API, where Claude API version `2026-10-21` replaced two fields. The per-user usage report and the per-user cost report lost `actor.email`, and `actor.email_address` took its place. The activity summaries response lost `summaries`, and `data` is now the field to read.

Two Python edits restore the notebook for requests sent with `anthropic-version: 2026-10-21`:

```python
email = row["actor"]["email_address"]  # was row["actor"]["email"]
activity = summaries_response["data"]  # was summaries_response["summaries"]
```

Any cell that reads the per-user cost report needs the first edit as well.